Deciding what matters in a repository that keeps changing is a job that a team can help with by adding context. Anthropic said on October 21, 2026 that such team-added context helps its scanning product make that decision. The product in question is Claude Security, whose beta announced that day scans as code changes without waiting for someone to begin a scan.